A brewery-management app plans ingredient orders with two Claude models: a smaller one runs the loop and consults a frontier model when it gets stuck. The founder asks the developer to prove that the second model earns its cost.

This arrangement is the advisor strategy, and the smaller model is called the executor. A fair test uses the app's real ordering tasks and two baselines. One is the same model at a lower effort level. The other is the next model down running alone. The pairing is justified only if it beats the single model's whole curve of score against spend.

The verdict also expires. An advisor pairing needs a recheck at every model release, because releases move both the capability gap between the two models and their price ratio. The developer should keep the test set and rerun the comparison whenever a new Claude model ships.